# Design note: what Anthropic hosting implies for Claude Desktop 3P

In the Enterprise Admin Console, Anthropic holds the organization's Claude Desktop 3P settings, and the organization's inference provider handles prompts and responses. Four limits are worth recording in a deployment design.

**Launch depends on `api.anthropic.com`.** When a device can't reach that host at launch, Claude Desktop can't connect to the inference provider until it downloads the configuration. The dependency is looser afterward: an app that's already running keeps working if its connection to Anthropic drops.

**The provider can't be the Claude API.** Even though the configuration comes from Anthropic, the Claude API isn't available as the inference provider with the console.

**Some settings have no place in the console.** It lacks bootstrap keys, along with settings that only make sense on the device, such as disabling claude.ai sign-in. Four keys can't be stored there either:

- `modelCatalogEnabled`
- `modelCatalogUrl`
- `deploymentDisplaySubtitle`
- `deploymentLogo`

**The model catalog fetch is set by version, not by the administrator.** A console-managed app on Claude Desktop 20.10192.0 or later gets the model catalog from Anthropic. Administrators have no way to switch that fetch off or to substitute a mirror. On versions earlier than 20.10192.0, a console-managed app never fetches the catalog, so a fleet that spans both sides of that version has some devices that fetch it and some that don't.